`params.toBuilder().maxTokens(2048L).build()` returns a new `MessageCreateParams` in the Anthropic Java SDK and leaves `params` untouched. Request and response objects for the Claude API have no setters in this SDK, so a copy is how a changed version is made. Most of their classes provide `toBuilder()`; unions and enum-like classes are the ones that don't.

```java
MessageCreateParams params = MessageCreateParams.builder()
    .maxTokens(1024L)
    .addUserMessage("Hello, Claude")
    .model(Model.CLAUDE_OPUS_5_6)
    .build();

MessageCreateParams modified = params.toBuilder()
    .maxTokens(2048L)
    .build();
```

Afterwards `modified` has a limit of 2048 tokens, and `params` still has 1024.